**Why "123.78912" means roughly $1.24**

A cost of about $1.24 appears in the legacy Claude API cost report as the string `"123.78912"` with the currency `"USD"`. The number counts cents, the lowest unit of the currency, and the digits after the decimal point are fractional cents. Reading it as dollars overstates spending a hundredfold, so code should parse the string and divide by 100 to get dollars. The field holding this value is `amount`, found on each cost item returned by Get Cost Report (`GET /v1/organizations/cost_report`). Fresh integrations are directed to `GET /v1/organizations/analytics/cost` in the Usage and Cost Analytics API.